**Do I need my own MCP client to use a remote MCP server?**

No separate client is required. A developer calling Claude through the Messages API can connect to remote servers that speak the Model Context Protocol (MCP) from that API itself. Building your own MCP client remains an option, and the Model Context Protocol project publishes a guide for it. The Claude API feature that lets you skip that work is the MCP connector.